**Why a saved skill's line endings and quotes differ from the upload**

A user uploads a skill with Windows line endings and curly quotes, then finds Unix line endings and different quote characters in the saved files. No message appeared, the administrator wasn't notified, and the app holds no original to compare against. This is how skill scanning works in Claude Desktop on third-party (3P). Any skill or plugin that earns a **Pass** or **Caution** has characters in its text files changed, which also includes replacing no-break spaces and removing most invisible and control characters.